**Q: I run platform operations, and I assume the Claude in Microsoft Foundry webinar stops once the model is deployed. Is there anything on managing it afterward?**

There is, so that assumption is mistaken. "Claude in Microsoft Foundry: Building agents for production," the on-demand webinar on claude.com, covers applying three kinds of controls to manage production deployments of Claude at scale: governance controls, observability controls and cost controls. This is one of the four things the session says viewers will learn. The other three are choosing the right Claude model, deploying and authenticating models with Microsoft Foundry and Microsoft Azure, and using foundational APIs to build agents that handle real workflows.